**Q: I can't check every line of the research memo and financial model Claude produced. How do I decide what to verify?**

Match your verification effort to the cost of being wrong. A variable name in the financial model can pass on a skim, while a claim that changes your valuation needs to be traced back to the filing it came from. Suppose Claude's memo concludes from a 10-K disclosure and a 10-Q guidance change that a biotech likely faces an additional safety study and later revenue. That conclusion is an inference that could move your position. Open both filings at the cited passages and confirm the disclosures say what the memo reports before you act on it.